When a Claude Code plugin bundles an MCP server and that server has settings, there are two places to handle them. Inside a session, open the `/plugin` panel and use its **Configure** item. From a shell or script outside a session, use the `--config` option of the install subcommand, written `claude plugin install --config`.